**Finding the models that generate the most output**

Suppose a team wants its Claude models listed by how many tokens they produce, not by overall volume. Sorting on total tokens happens by default, so the team has to ask for a different metric. Grouping by model and passing `order_by=output_tokens` does this. The other accepted values are `uncached_input_tokens`, `requests`, `time`, and the default, `total_tokens`. All five belong to the endpoint that returns token counts by type, `GET /v1/organizations/analytics/usage`, part of Claude Platform's beta Usage and Cost Analytics API.